**Can Didit in Claude screen wallets, or just names?**

Wallets are covered. The Didit MCP server, which Didit lists as a plugin in the Claude marketplace, screens four kinds of subject according to that listing: people, companies, wallets and transactions. The screening looks for AML risk, meaning anti-money-laundering risk, and for fraud risk. The listing presents it as one part of an identity and fraud stack that Claude reaches over natural language, together with identity verification for individuals and verification for businesses.